Unrecognised event types used to pass through to the caller when streaming from Bedrock on 0.x; the `anthropic` Python SDK 1.x drops them before they reach application code. Anyone who wrote a check to throw such events away may remove it. Anyone who consumed invocation metrics from the stream loses that data after upgrading, and is asked by the SDK to open an issue. The single known frame behind both situations is `amazon-bedrock-invocationMetrics`.